Someone who makes slide decks in PowerPoint may want Claude's help without moving to another application. The Anthropic product for that need is Claude for PowerPoint. With it, both the building of a presentation and the editing of one take place while the person stays in the PowerPoint app. The name Claude in PowerPoint refers to this same product.